An accounts-payable automation has Claude fill in invoice forms in a desktop application, often with several steps in a single turn. Its developer wrote a helper that stamps a caching marker on every step's result, hoping for finer-grained reuse, and now the request runs out of markers quickly.

With the Claude API's computer use and browser use toolsets, such a turn is a batch action. A prompt caching marker, `cache_control`, is accepted on any of the turn's member `tool_use` or `tool_result` blocks, but it takes effect at the end of that batch. Three markers in one batch therefore act as a single cache breakpoint. All three still count toward the request's limit of four breakpoints.

The helper should add `"cache_control": {"type": "ephemeral"}` to at most one block in any turn. The breakpoint lands in the same place, and only one of the four is used.